Take the string `claude-fable-5`, which identifies Claude Fable 5 on the Claude API. Asking how long that model is committed to stay around, or whether it counts as legacy, is a lifecycle question, and Claude Platform answers it on the "Model deprecations" page, which covers status and retirement commitments for each Claude model. Asking how an ID like this one works next to aliases and pinned snapshots is a naming question, and it belongs to a different page, "Model IDs and versioning."